User prompts, assistant responses, tool calls and tool results, taken in sequence from one conversation with Claude, make up what the Compliance API calls a transcript. The conversation itself is called a session. A reviewer at a Claude Enterprise organization who retrieves a Claude Code transcript therefore sees the tool activity as well as the messages, all belonging to that one conversation.